**A first script that reasons and prints only the answer**

A volunteer for a beekeeping association wants a small Python script that diagnoses hive problems. Claude should reason through tricky cases, but members should see only the final advice.

Adaptive thinking on the Claude API suits this: Claude determines per request whether to think and how long, with no token budget to set. With the Anthropic Python SDK and Claude Opus 5.6, the volunteer creates a client, sends the request with `thinking={"type": "adaptive"}`, and prints only blocks of type `"text"`.

```python
client = anthropic.Anthropic()

prompt = "The colony has plenty of honey but keeps shrinking. What could explain it?"

response = client.messages.create(
    model="claude-opus-5-6",
    max_tokens=16000,
    thinking={"type": "adaptive"},
    messages=[{"role": "user", "content": prompt}],
)

for block in response.content:
    if block.type == "text":
        print(block.text)
```

Because the loop checks `block.type`, it works whether or not the response includes a thinking block.